**Q: Our admin controls plugins and hasn't made the Product Management one available. I assume that means I can't draft PRDs in Claude Cowork until they do?**

You don't have to wait. The Product Management plugin, which includes the `/write-spec` skill, is optional for writing a PRD (product requirements document) in Claude Cowork. When an admin manages plugins and this one isn't available yet, skip it and use a plain prompt. Ask Cowork to interview you first about the problem, who hits it, the constraints, and how you'd measure success. Then have it draft the PRD in your template file, call out goals and non-goals, match the depth of a PRD you trust, and flag every open question for design review. That prompt works without the plugin.